# Troubleshooting Claude computer use: missing actions and setup gaps

**Symptom: your application receives Claude's request to click or type, but nothing happens on screen.**

Computer use is tool use applied to a computer interface, and Claude has no direct control of the machine. Its output is a tool use request, a message naming a tool and its inputs. Your server has to receive that request and perform the matching action, whether that is clicking a button, typing text or taking a screenshot. Check that something in your infrastructure does this translation. Anthropic's reference implementation does it with code that simulates keypresses and mouse movements, working with a Docker container that runs Firefox.

**Symptom: you cannot get the reference implementation started.**

For the setup taught in the Claude Academy course "Claude with Amazon Bedrock", confirm the three prerequisites:

- A Docker runtime is installed. The choice is open, and orbstack.dev is one example.
- An AWS profile is configured on your machine. Look up its name in the AWS credentials file; it is usually "default".
- You have the reference implementation from the Anthropic quickstarts repository.

When all three are present, one `docker run` command starts the container.

**Symptom: the container is up, and you are unsure whether you are looking at the right thing.**

The Claude Computer Use Demo shows two panels. Chat with Claude happens on the left, where a notice warns never to give access to sensitive accounts or data. The browser environment in which Claude works with web pages and applications appears on the right.